During a rushed setup, a startup's only admin entered `*.amazonaws.com` and `*.googleapis.com` so that Claude's cloud calls from Slack would work on the first try. The channel's environment has a short list of permitted hosts, and he has been counting on that list to rein Claude in.

It won't for these domains. In Claude Tag's federated agent access, those provider-wide wildcards on a cloud connection allow every host under the domain, including hosts that the channel's environment doesn't allow.

To clean up, he opens the **Cloud roles** table and checks the **Allowed hosts** column for each connection. Wherever a wildcard appears, he opens the **Edit connection** dialog and replaces it with the hosts Claude needs, for example `s3.us-east-1.amazonaws.com` or `storage.googleapis.com`. Specific hosts like these limit services; they still serve every customer of that cloud.